`availableModels` in a Claude apps gateway policy is the model allowlist. Both the Claude Code CLI and the gateway enforce it, the gateway doing so at `/v1/messages`, so a patched client can't get around it. Adding `enforceAvailableModels: true` makes the Default option resolve to a model inside the list. Other common keys, namely `permissions`, `allowManagedPermissionRulesOnly`, `env`, `hooks`, and `managedMcpServers`, are enforced only by the CLI.

```yaml
cli:
  availableModels: [claude-opus-4-8, claude-sonnet-4-6, claude-haiku-4-5]
  enforceAvailableModels: true
```